A help desk technician, Rhea, is preparing a pooled laptop for its next user. Her checklist says to set the Claude add-in in Outlook back to asking before it edits, but the menu for that isn't in the row with the + button at the message box.

In Claude for Outlook, a hidden permission mode menu means that the administrator's settings keep Claude asking before edits. That does not erase history: a mode chosen earlier on the device stays saved. It takes effect again for anyone whom those settings don't cover, or once the administrator removes them.

Rhea can clear the saved mode by deleting the add-in's data on the device, for example by clearing the Office add-in cache on Windows. Doing so also deletes chat history, memory notes, uploaded skills, connector registrations, and settings for every Claude for M365 add-in using the same storage.